A startup's founder is budgeting for next quarter. His company has a commitment with Anthropic and also holds some credits, and he wants to know which of them can cover Claude usage in a partner product and what other bill might arrive.

For Tines 3B, the answer comes from linked billing (beta), available when Anthropic directly bills the customer's Claude Platform organization and that organization is linked in Tines 3B. Anthropic then bills the Claude usage there, and the customer can use an existing Anthropic commitment or pay as you go. Two cautions belong in his budget. Some credits can't be used, so he shouldn't assume that his will apply. Any subscription that Tines 3B charges is billed separately from the Claude usage.